Every number in a grant proposal has to be traceable, and a grant writer for a maternal health clinic network is wary of statistics that an AI tool returns without saying where they came from. The Demographic and Health Surveys (DHS) MCP on the Claude marketplace addresses this concern. The MCP lets AI tools query the public aggregate-indicator API of the DHS Program, and its listing says: "All results include appropriate citation (survey, country, year)." According to the listing, then, each result names three things: which survey produced it, which country it covers, and which year it belongs to. This is useful because the DHS Program spans more than 90 countries and 450+ surveys, by the listing's count. The grant writer can carry the survey, country, and year into the proposal's footnotes.